**Q: I stopped Claude while Claude Code was in the middle of compacting, and right away I got "Prompt is too long". Did I corrupt or lose my conversation?**

Nothing was lost. Your conversation is unchanged, which also means it is still large enough to need compacting. Run `/compact` to summarize the earlier turns, then send your message again.

This behavior belongs to older releases: before Claude Code v2.1.304, stopping Claude at the moment it was compacting could end the turn with the `Prompt is too long` error. Update Claude Code to v2.1.304 or later so that the error doesn't come back the next time you interrupt a compaction.